`/invite @Claude` is the Slack command that adds Claude to a channel by hand for Claude Tag on-call, the incident-response feature on the Team and Enterprise plans. During setup, the channels Claude works in can be picked directly, set through a channel-name prefix such as `incident-`, or both. The command covers two cases: a private channel, and a channel that matches the prefix but that Claude didn't join. Type it inside the channel in question:

```
/invite @Claude
```